Priyanka, an analyst, is tired of approving tool calls while she chats with Claude. Her administrator has already turned on `autoModeEnabled` in Claude Desktop on third-party (3P), so she files a ticket saying that the setting is broken in her conversations.

Nothing is broken. Chat conversations in Claude Desktop on 3P always run in the default permission mode. Auto mode, a reduced-supervision mode, is rejected for Chat, and so are the other reduced-supervision modes. The value of `autoModeEnabled` makes no difference to this.

The app enforces the restriction on Claude, not only in the UI, so the administrator can close the ticket with that explanation: changing `autoModeEnabled` will not move a Chat conversation out of the default permission mode.